Every night, a script that Anil set up at a publishing house runs Claude Code non-interactively to summarize manuscripts. Now and then a result reads differently from the rest. He suspects that another model answered, but he has only been able to guess.

Claude Code 2.1.359 (January 5, 2027) added `model_fallbacks` to the JSON output of `claude -p`, which his script requests like this:

```
claude -p --output-format json
```

When the main conversation switches models after an error or a flagged message, `model_fallbacks` gives both models and the reason for the switch. Anil can have his script store that field beside each summary, which shows him which runs changed models and why. The field describes the main conversation, and it was added to the `--output-format json` output specifically.